Five to six sets of past minutes are what Anthropic's corporate-legal plugin (claude-for-legal repository) needs to learn a company's house format for minutes. They must come from closed board or committee meetings, and where both formats exist the upload should include a full-board set and a committee set. Anyone who has none to share during setup may supply them afterward with `/corporate-legal:cold-start-interview --module board`. The plugin calls these documents seed minutes; its board-minutes skill depends on them and asks for them whenever they are absent.